**The AI Fluency Index**

The AI Fluency Index is an Anthropic Education Report, originally published on February 23, 2026. It measures 11 observable behaviors across thousands of Claude.ai conversations in order to understand how people develop the skills to collaborate with AI. Anthropic describes the Index as a baseline: a measurement of how people worked with AI at the time of the study, and a foundation for tracking how those behaviors evolve over time as models change.